Best-effort availability, with a request prioritized alongside all other requests, is the treatment the Claude API gives by default. The service tier that works this way is called Standard, or the standard tier. It differs from Priority Tier, which is limited to organizations with an existing capacity commitment and whose requests rank ahead of all others. Anthropic classifies service tiers as legacy.